**Nobody on my team codes. Doesn't customizing Claude's financial services plugins need a developer and a server?**

It needs neither. Anthropic's financial services plugins for Claude are file-based, and you can customize one without writing code or setting up infrastructure. You can ask Claude to customize a plugin for your firm, or edit the files in your own copy of the repository, for example by adding your firm's terminology to a skill file.

Code is possible when you want it. A skill within a plugin can include executable scripts written in Python, JavaScript, or Bash, placed in a `scripts/` directory. That directory is optional, so a team without developers can still adapt a plugin to its workflows.